Staying on a 4-series Claude model does not rule out reusable, on-demand packages of domain expertise. An application can use them with `claude-haiku-4-5-20251001` or `claude-sonnet-4-6`, or with any of four Opus versions, namely `claude-opus-4-5-20251101`, `claude-opus-4-6`, `claude-opus-4-7` and `claude-opus-4-8`. Those six are the 4-series entries on the supported-model list for Agent Skills.